After a confusing week of handoffs, a team lead at a food delivery service asks Ingrid when each of their Anthropic notification endpoints was set up and when anyone last touched it. She also needs to know the date format before she parses anything.

Two attributes answer her. Every item returned by the `anthropic_beta_organization_webhooks` data source in the Anthropic Terraform provider (public beta) carries `created_at` and `updated_at`. The first says when the webhook endpoint was created, and the second says when it was last changed. Both are of type String rather than Number, written in RFC 3339 format, so her script should parse them as RFC 3339 timestamps.

Both are read-only. `created_at` is also the field that the data source's `order` argument sorts on, newest first by default.